`period_to_date_spend / amount` is the ratio that shows how close a Claude Enterprise member is to their spend limit. Both values come from `GET /v1/organizations/spend_limits/effective` in the Spend Limits API, but the division is the caller's job, as the API has no server-side filter for this ratio. Compute it for each member whose cap is positive, and flag results at or above a chosen threshold, for example 80 percent. A member whose `amount` is `"0"` (included usage only) should be treated as already at the limit.